**To read response headers from the Claude API in Go, do I have to give up the typed message and hand-roll the request with `net/http`?**

You can have both from one call. The Anthropic Go SDK's `option.WithResponseInto()` stores the raw HTTP response in a variable that you declare, and the method still returns the parsed message:

```go
var response *http.Response
message, err := client.Messages.New(
	context.TODO(),
	anthropic.MessageNewParams{
		MaxTokens: 1024,
		Messages: []anthropic.MessageParam{
			anthropic.NewUserMessage(anthropic.NewTextBlock("Define entropy.")),
		},
		Model: anthropic.ModelClaudeOpus5_6,
	},
	option.WithResponseInto(&response),
)
if err != nil {
	panic(err)
}
fmt.Printf("%+v\n", message.Content)
fmt.Printf("Headers: %+#v\n", response.Header)
fmt.Printf("Status Code: %d\n", response.StatusCode)
```

The variable's type is `*http.Response`, and the option receives its address, `&response`. Headers are then in `response.Header` and the status code is in `response.StatusCode`.